**Where to report a bug or send a change for the Claude Code Base Action**

A developer who wants to file an issue or open a pull request about the Claude Code Base Action should do it in anthropics/claude-code-action, the main repository. The code lives there in a directory named `base-action`. An automated process mirrors that directory into a separate GitHub repository, and this copy should receive neither pull requests nor issues. That copy is anthropics/claude-code-base-action.